**Before I let my students loose on `/legal-clinic:draft`, what won't it do for them?**

The skill, from Anthropic's claude-for-legal repository, states its own limits. It produces a first draft only, not final work product, so the student revises and the professor reviews. Missing facts are flagged for the student to get, never guessed. Filing is not its job: the professor reviews and the student files per clinic procedure. Strategy and legal theory stay with the student, since the draft follows the most common approach for the document type and the student decides whether that suits the client. Jurisdiction-specific research is still needed, because the skill applies ingested local rules and flags where rules weren't ingested or might have changed.